An Enterprise organization that wants a record of sessions with Claude in Microsoft Word will not find that activity in its audit logs. The sessions are available through a different feature, provided the organization has it enabled: the Compliance API. Existing Compliance Access Keys work for them, and nothing extra has to be configured. Audit logs and the Compliance API are separate features, so the Claude for Word add-in can be absent from the first and present in the second.